The owner of a small brewery hired a contractor to build an agent that plans brewing schedules around tank availability. Before quoting, the contractor needs plain answers for the proposal: where the agent can run, and how mature the feature is.

Claude Managed Agents has two supported platforms, the Claude API and Claude Platform on AWS. It is in beta on both, so choosing one over the other does not change the release status that the proposal should state.

The feature is also tied to a beta header, whose value must be written exactly:

```text
managed-agents-2026-04-01
```

The contractor can therefore write that the scheduling agent will run on Claude Managed Agents, a beta feature with the beta header `managed-agents-2026-04-01`, on whichever of the two platforms the brewery prefers.